A space in place of a period can be enough to break a company lookup. "Character AI" may not resolve in S&P Global's identifier system even though "Character.ai" does, because the system is strict about spelling and punctuation. Letter case is handled more loosely, with "openai" and "OpenAI" treated as equal. The safe route when unsure is the `company_id` (for example `C_1829047235`), which Rule 6 of the S&P Global plugin's funding-digest skill says is guaranteed to resolve.